**The Archive anyway option in Claude Desktop**

**Archive anyway** is the choice that discards uncommitted changes when Claude Desktop asks about them while archiving a Code tab session that has a worktree (an isolated Git copy of the project). To keep the work, cancel the prompt and commit. Desktop doesn't always ask, though. When untracked files are the only changes, it can delete them with no prompt once a pull request that Claude opened in the session merges, so commit the ones you want before that merge.